**Servers first, then clients, then tooling**

A Model Context Protocol (MCP) server operator does not have to wait for clients before publishing a pre-connection metadata document, since doing so is the optional first step and needs no client support. The recommended second step falls to clients, which add fetching to improve discovery and validate before connecting. Tooling for registries, security scanning, and automated discovery is a third step marked as future. These are Phases 1, 2 and 3 of the MCP Server Cards migration path in SEP-2127, a proposal created on 2026-01-21 that is now Final and historical.